A Google Cloud credentials file can be refused by Claude Desktop on 3P because of where its fields point. When preparing such a file for Google Cloud's Agent Platform (formerly Vertex AI), an administrator should look for addresses outside Google's own services and for a domain that differs from `googleapis.com`. The addresses in question are the values of `token_url` and `service_account_impersonation_url`, and the domain is the value of `universe_domain`.